**I assumed the Pipedrive connector only lets Claude read from the CRM. Does it have any tools that write to it?**

It does, so the connector is not read-only. Among the tools (the named operations that the connector offers Claude) in its Claude marketplace listing, seven create or change Pipedrive records. Five of them add something new: `addActivity`, `addDeal`, `addNote`, `addOrganization` and `addPerson`. A sixth, `convertLeadToDeal`, turns a lead into a deal, and `updateActivity` changes an existing activity. These sit alongside the connector's tools for retrieving and searching records.